**Q: Before I spend the weekend writing MCP client code for my Claude app, is any of this already built into the API?**

Yes, for remote servers. The MCP connector, a beta feature of Claude Platform, connects the Messages API directly to remote Model Context Protocol (MCP) servers, so you don't implement a separate MCP client. You describe the server in the request's `mcp_servers` array and add a matching `mcp_toolset` entry to `tools`. Claude can then call that server's tools through the Messages API.

Check two limits before you drop the weekend plan. The server must be publicly exposed through HTTP, which means a local STDIO server cannot be connected directly. Tool calls are also the only part of the MCP specification that the connector currently supports.